**What changes in the loop when computer use shares `tools` with bash and the text editor?**

*Experienced with tool use, new to this toolset. I plan to send this from Python:*

```python
tools=[
    {"type": "computer_toolset_20260801"},
    {"type": "text_editor_20250728", "name": "str_replace_based_edit_tool"},
    {"type": "bash_20250124", "name": "bash"},
]
```

Your dispatcher has to handle the bash and text editor `tool_use` blocks in the same pass as the computer calls. Anthropic's sample agent loop for Claude computer use was written for a `tools` array holding the computer use toolset alone. Its `process_tool_calls` helper answers only computer use member calls, the blocks carrying `"toolset_name": "computer"`. The loop also reads a turn with no answered calls as task completion. Left unmodified, it would see a turn containing only a `bash` request, answer nothing, and return as though the job were finished.